**Two test cases to add before February 5, 2027**

A taxi-dispatch company wrote its own checker for its Access Transparency transparency log (beta, Compliance API). Every test uses one signature and one kind of key, so the suite says nothing about the ML-DSA-65 key that joins the ECDSA key on February 5, 2027.

A custom verifier must meet two requirements before that date, and each deserves a test. First, a checkpoint (the log's signed statement) with more than one signature line must be accepted. Second, a key whose `algorithm` the verifier does not support must be skipped before its `verifier_key` is parsed. In Python, for an ECDSA-only verifier given the parsed response of `GET /v1/compliance/transparency_log/keys`:

```python
def usable_verifier_keys(response):
    return [k["verifier_key"] for k in response["log_keys"]
            if k["algorithm"] == "ecdsa_p256_sha256"]
```

Only the strings this returns go on to the parser.